**Q: Once the Bio-Research plugin has helped me brainstorm project ideas, does it do anything to weed out the weak ones?**

Critical evaluation is Phase 3 of the Intuition Pumps workflow in the scientific-problem-selection skill of Anthropic's Bio-Research plugin. The earlier phases gather context about the researcher and apply intuition pumps, the prompts that generate ideas. Phase 3, "Avoiding Common Traps," then tests those ideas against five common traps:

1. The Truffle Hound
2. Applying Existing Tool to New System
3. Jumping on the First Idea
4. Too Many Fixed Parameters
5. Too Few Fixed Parameters

Each trap comes with a warning and a self-check question to ask about the idea.